Filling in next year's operations calendar, Rachel wants recurring checks that catch outdated help pages, unhelpful ones and topics nobody has written about.

A schedule in the `/kb-article` skill, from the customer-support plugin in Anthropic's knowledge-work-plugins repository, sets four such knowledge base activities. Two are monthly. The stale content check flags articles not updated in 6+ months, and the analytics review checks which articles have low helpfulness ratings or high bounce rates. Two are quarterly. In the accuracy audit, the support team reviews top-traffic articles, and the gap analysis identifies top ticket topics without KB articles. The skill's stated reason for keeping a schedule is that knowledge bases decay without maintenance. Rachel's calendar gets the stale content check and analytics review every month, and the accuracy audit and gap analysis every quarter.